**List Connector Requests: filters apply on every page**

List Connector Requests (`GET /v1/organizations/connector_requests`) in the Claude API applies its filters again on each page. A Connector Request, which gathers members' requests for one connector in claude.ai's directory, can therefore change position while a client pages. One that is decided during paging through `status[]=pending` drops out of later pages. One that a member asks for again during paging can appear twice or be skipped. The endpoint is part of the Connectors API, in beta for Claude Enterprise organizations only.